**Go SDK: when does `StopDetails` carry a refusal, and when is it silent?**

It depends on the idle event's reason. In Claude Managed Agents (beta) with async tools, the field is `stop_details` (`StopDetails` in Go and C#, `stopDetails` in Java and PHP). After a refusal, an idle event with `requires_action` reports the refusal there even if it came with no category and no explanation. An idle event with `end_turn` is stricter and reports it only when the refusal supplied a category or an explanation. Repeats need handling too: idle events that follow can carry the same refusal again until the next model request, so your Go code shouldn't treat each occurrence as a separate refusal.